**We've tuned our Claude integration about as far as we can, and users still say it feels slow. Can the front end help at all?**

It can. User experience design is one of the six latency levers in the Claude Cookbook notebook "Latency Optimization on the Claude API," and it targets perceived wait time. The notebook names two techniques: stream outputs, and show loading states while the model is working.

With streaming, users see the response as it is produced, without waiting for the whole thing. A loading state shows them that work is under way. Both aim to minimize how long the wait feels, which matches the complaint your users are making.